**Why an MDM-managed device can stop contacting its bootstrap server**

Claude Desktop may stop calling an organization's bootstrap server (the HTTPS endpoint that returns each user's configuration) even though the MDM profile still carries keys such as `bootstrapUrl`. One cause is a user signing in to an organization that uses the Enterprise Admin Console, which lets that user switch the device over to that organization's configuration. Any such organization qualifies. The safeguard belongs in the MDM profile: limit the device to one deployment mode by restricting it to Claude Desktop on 3P.